To dictate prompts in Claude Code, the terminal it runs in needs permission to use the microphone. Windows users grant this by switching on microphone access for desktop apps, found at Settings → Privacy & security → Microphone. Mac users enable their terminal app in the list at System Settings → Privacy & Security → Microphone. After the permission is granted, run `/voice` again. These steps clear the error that reads `Microphone access is denied`.